Enterprise Frontier Safeguards (EFS), currently in beta, has three prerequisites on Claude Platform on AWS. The person setting it up needs the Admin role in the Claude Console. The organization needs to have access to EFS. The IAM principal in use needs the relevant IAM permissions. All three should be in place before setup begins.